# Decision guide: Claude Code's Bash sandbox, or a container or virtual machine?

Claude Code runs shell commands for Claude on your machine. Bash sandboxing, which stays off until you enable it, runs those commands under limits that the operating system enforces. With it off, a command can modify every file you can edit and contact every server you can reach. Whether the sandbox is enough depends on what worries you.

**You worry about accidents.** Turn on Bash sandboxing. A command can do something you never intended, such as deleting files in the wrong folder or fetching a script from a website you don't recognize. In the sandbox, such a command can fail instead of changing files outside the folder where you started Claude Code or connecting to a website you haven't allowed. These limits hold for sandboxed commands both when you approve them by hand and when auto mode, the permission mode in which Claude Code can approve commands without asking, approves them.

**You worry about someone steering Claude.** Use a container or virtual machine. Bash sandboxing isn't a security boundary. Anyone able to choose the commands Claude runs, through a malicious repository for example, can get around it. One route is getting Claude to rerun a command outside the sandbox.

**You want to limit everything Claude Code can reach.** Choose a container or virtual machine here too, because the Bash sandbox leaves parts of a session uncovered. Command hooks and local MCP servers run outside it with the same access you have. Commands that you exclude from the sandbox run outside it as well.